# Lesson: typing one browser turn in TypeScript

This lesson builds a single typed turn for the beta browser toolset in Anthropic's TypeScript SDK, without the tool runner. `MyBrowser` is a driver class that extends `BetaAbstractBrowserToolset20260801`, `backend` is your browser automation wrapper, `urlPolicy` is your URL policy, and `client` is the Anthropic client.

Three beta types cover the data. `Anthropic.Beta.BetaMessageParam` types the history, `Anthropic.Beta.BetaToolUseBlock` types Claude's calls, and `Anthropic.Beta.BetaToolResultBlockParam` types your answers.

```typescript
const browser = new MyBrowser(backend, { urlPolicy });
try {
  const messages: Anthropic.Beta.BetaMessageParam[] = [
    { role: "user", content: "Open example.com" }
  ];
  const response = await client.beta.messages.create({
    model: "claude-opus-5-6",
    max_tokens: 1024,
    tools: [browser.toJSON()],
    messages
  });
  const calls = response.content.filter(
    (block): block is Anthropic.Beta.BetaToolUseBlock =>
      block.type === "tool_use" && block.toolset_name === browser.toolsetName
  );
} finally {
  await browser.close();
}
```

Notice the request first. TypeScript passes `browser.toJSON()` in `tools`, whereas the Python SDK accepts the instance itself as `tools=[browser]`.

The filter mixes two spellings. The API block's field is `toolset_name`, and the driver's property is `toolsetName`. Writing the callback as a type predicate narrows `calls` to `BetaToolUseBlock` items.

Still inside `try`, declare `const results: Anthropic.Beta.BetaToolResultBlockParam[] = [];` and answer a call like this:

```typescript
const result = await browser.toolResult(call);
results.push(result);
```

The array returns to Claude in the next `user` message, after the assistant content has been added to `messages`. When a result has `is_error` set to true, the turn's remaining calls must be answered without running.

The `finally` block with `await browser.close()` plays the role that `with MyBrowser(backend, url_policy=url_policy) as browser:` plays in Python.